A tester on a crossword-publishing site is generating test cases from Claude's published login configuration, one for every listed option. That yields a matrix of two token signatures times two identifier styles, and she wonders whether the app must survive all four.

It doesn't have to. Two fields in the discovery document for signing in with Claude (beta) list more values than a single app gets.

`id_token_signing_alg_values_supported` shows `ES256` and `RS256`, but an app uses one. ID tokens use ES256 unless the app is switched to RS256 in the Claude Console, and the app should accept only its own setting, except during a switch.

`subject_types_supported` shows `public` and `pairwise`, but the `sub` value that an app receives is always pairwise. The tester can remove the `public` cases entirely.